**Q: Shell commands in Cowork die after three minutes, so I've been chopping my scripts into pieces. Any way around that?**

That limit is out of date if your Claude Desktop is current. From v6.6395.0 (2026-11-17), a shell command in Chat and Cowork could run for up to 600 seconds. Before that, with the managed configuration key `mcpToolTimeoutSec` unset, it stopped after about 3 minutes.

The key could shorten the time but not extend it: if `mcpToolTimeoutSec` was set to a value lower than 600, that value became the limit for shell commands. If yours still stop early, check the app version and ask your administrator whether that key holds a lower number.